The CI/CD pipeline of anthropics/riv2025-long-horizon-coding-agent-demo, an archived AWS re:Invent 2025 demo, natively supports one stack: a React + Vite frontend with build output in `dist/`, an AWS Lambda + API Gateway backend, DynamoDB for persistence, and CDK for infrastructure. The repository's `BUILD_PLAN_TEMPLATE.md` allows for other choices, such as Next.js, PostgreSQL or ECS, but says that a plan choosing a different stack should note which workflows or IAM policies would need adjustment.